"The 4 Ds of AI Fluency — Behavioral Indicators" is a tutorial in Claude Academy's AI Fluency collection. It gives the full list of AI fluency behaviors cited in the Anthropic Education Report. The tutorial works as a quick reference: it shows what each behavior looks like and places specific tactics alongside it that readers can try in their day-to-day work.